# From transcripts to team findings: inputs and outputs in Claude Cowork

Research synthesis is the step in which raw interview transcripts become themed findings backed by quotes. Claude Academy presents it as a design use case for Claude Cowork that takes roughly 10 minutes and ends in a research findings doc.

The first route by which material reaches Claude is the working folder. A researcher collects the raw transcripts, the discussion guide and the participant roster in one folder on their machine and gives Claude access to it in the Claude desktop app. That folder serves as both input and output: Claude reads from it and writes the themed findings doc back into it. Supplying context this way means that each transcript is read and that nothing rests on memory.

Connectors form the second route. Each one links Claude to a single tool, and the user controls permissions and access. With Google Drive connected, Claude reads transcript docs from the study folder and writes the findings doc back. An Airtable connector lets Claude read the research tracker, which keeps findings, participants and tags linked to the source sessions. Miro is optional, and it is used to place the themes on a board as sticky clusters for the workshop debrief.

The method itself can travel too. A researcher who has saved their approach as a custom skill, such as `/interview-findings`, can share it with teammates. The skill brings along its taxonomy and quote format, so all researchers on the team cluster alike and product managers get a consistent findings doc regardless of who ran the study.